# Annotated trace: a `resumption_token_required` error and its repair

A research assistant on `claude-sonnet-5-5` enables Resumable Messages (beta). After a process restart it lost its resumption token and resent the conversation. The `assistant` message held these blocks:

```
1. tool_use          complete, not skipped
2. connector_text    followed by block 3
3. server_tool_use   no result, not skipped
```

The turn had also produced an incomplete block of text.

**Response.** The API returned a 400 `invalid_request_error` with `resumption_token_required` in `error.details.error_code`. It reports an error whenever it can't resume, and doesn't restart the turn. The other possible codes are `resumption_request_changed`, `resumption_token_invalid` and `resumption_token_unusable`.

**Cause.** The request had no token, and `messages` ended in a server tool call. Ending in a server tool result or an incomplete `thinking` block triggers the same code, as does a tokenless continue request from a paused response on a message thread with empty `messages`. Sending the token would fix it, but this client had none, so it asked Claude to continue.

**Repair.**

- Block 1 got a `tool_result` at the start of a new `user` message. Had the turn ended in a refusal, the client would have sent an error result without running the call.
- Block 3 was deleted, as any unskipped `server_tool_use` or `mcp_tool_use` block without a result must be.
- Block 2 was removed because no tool call or `fallback` block followed it any longer.
- The incomplete text was copied into a `text` block at the end of the `assistant` message. Without that copy, Claude doesn't see it.